**`userPluginUploadsEnabled` and the automatic copy**

`userPluginUploadsEnabled` is the administrator setting for plugin uploads in Claude Desktop on third-party (3P). It also decides whether the automatic copy of earlier third-party sessions brings the plugins you uploaded under your previous configuration. If the administrator has turned plugin uploads off, those plugins are left out of the copy. Otherwise they come over, and each one remains on or off as you had it.